Every file in a freelance developer's remote tutoring app compiles cleanly, yet the final step that joins them into a program fails, complaining about a function it cannot find.

With the Zoom Video SDK for Linux, that linker error reads "undefined reference to `CreateZoomVideoSDKObj'". The "Common Build Errors" guide in the Zoom plugin, a partner-built Claude plugin in Anthropic's knowledge-work-plugins repository, states the cause: the project is not linking `libvideosdk.so`, the SDK's shared library. The fix takes two CMake lines:

```cmake
link_directories(${CMAKE_SOURCE_DIR}/lib/zoom_video_sdk)
target_link_libraries(${PROJECT_NAME} videosdk)
```

The first line points the linker at the `lib/zoom_video_sdk` folder inside the project's source directory. The second links the library to the project under the name `videosdk`. The guide files this entry under linker errors.